**Q: Our proxy drops connections after 20 quiet seconds, and structured JSON streams from Claude Sonnet 5.6 keep getting cut. Shouldn't pings keep them alive?**

Twenty seconds is too tight. Structured outputs in the Claude API (replies or tool inputs held to a JSON schema) stream in larger pieces, and during a long pause the pings can be 30 seconds apart. Set the idle timeout comfortably above that gap.

Give `max_tokens` similar slack. When you use structured outputs on Claude Opus 5.6 or Claude Sonnet 5.6, output that isn't returned to you can count toward the limit, so a cap sized to the visible JSON can run out early. Allow about twice the expected output: for a reply of around 3,000 tokens, set `max_tokens` near 6,000.